**Reference Sheet: The Ten Tools of the Carbon Arc MCP Server**

The Carbon Arc MCP Server appears in the Claude marketplace with ten tools. Its listing gives them by name in alphabetical order. The table below regroups them by the wording of their names only.

| Name pattern | Tools |
|---|---|
| Begins with `search_` | `search_docs`, `search_entities`, `search_insights` |
| Begins with `get_` | `get_entities_from_insight`, `get_filter_options`, `get_insights_from_entity` |
| Ends with `_to_insight` | `framework_to_insight`, `text_to_insight` |
| Other names | `data_library`, `ontology` |

The count comes to three search tools, three get tools, two tools ending in `_to_insight` and two others. Two of the names mirror each other: `get_entities_from_insight` and `get_insights_from_entity`.

These tools belong to a server that Carbon Arc presents as a data infrastructure layer. In Carbon Arc's account, the server provides access to proprietary data and thereby turns natural language questions into real-world signals for decision-making. The marketplace tagline is "Data infrastructure for the AI economy."

Separately from the tool names, the listing states the server's core functions. Among them is searching for companies, locations and metrics by name, based on available data. The functions also include exploring the relationships between entities and available data, and analyzing trends across different time periods and geographic regions.